**Retry checklist for an `available_on_other_model` refusal**

`available_on_other_model` appears as `stop_details.resumption.type` when another model can take over a refused turn under Resumable Messages, a Claude API beta. The client resends the request within 5 minutes and makes these edits:

1. Copy the refusal's token into `resumption.token`.
2. Change `model` to one that a fallback credit retry allows.
3. Drop `fallbacks`.

If the conversation lives on a message thread, the retry includes the full conversation, sent in a new create request or without `thread`.